**Accepted but not enforced: marking a field as an email in Claude Code**

You may want a schema for a non-interactive Claude Code run to label a field as an email address. Claude Code v2.1.205 and later let such a label through without rejecting the schema, yet it does not enforce what the label says. The label counts purely as an annotation. This is how the JSON Schema `format` keyword, as in `"format": "email"`, is handled when it appears in the value of the `--json-schema` flag.